In a RAG-enabled Claude project, filenames matter. RAG (retrieval augmented generation) has Claude search the uploaded documents for relevant information instead of loading everything at once, and clear, descriptive filenames help Claude understand and retrieve the right information more effectively. Naming files well is a best practice for users on Pro, Max, Ultra, Team, and Enterprise, the plans where RAG for projects is available.